Helga keeps a set of old batch scripts running for a warehouse, and her terminal of choice is the classic Windows command prompt. She needs to give Claude Code a timeout value and finds only Bash and PowerShell examples in her team chat.

Windows CMD uses the `set` command for environment variables. Helga runs it before starting Claude Code:

```batch
set API_TIMEOUT_MS=1200000
claude
```

The value holds for that terminal session. To have it in every session, she uses `setx`, whose syntax differs: the name and the value are separated by a space rather than an equals sign.

```batch
setx API_TIMEOUT_MS "1200000"
```

The final step after `setx` is opening a new terminal, and she launches `claude` from there.